**Worked example: matching a week's needs to Claude features**

Priya is a marketing lead on a Claude Team plan. She lists four needs and picks a Claude feature for each.

**1. "I keep giving Claude the same background."** She needs reusable context. Projects and Skills are the features that give Claude reusable context, so she starts there.

**2. "I have to make a deck and share it."** Artifacts are how work such as designs, decks, and documents is created and shared in Claude. Because Priya is on Team, one condition applies: on Team and Enterprise plans, the admin controls whether designs, decks, and documents are available. She confirms with her admin before planning around the deck.

**3. "Claude should work with my tools, our company's knowledge, and the web."** Connectors, Enterprise Search, and Research cover these three. Research needs a paid plan (Pro, Max, Ultra, Team, or Enterprise), and Enterprise Search needs Team or Enterprise. Her plan satisfies both. A freelance colleague on Pro could use Research but not Enterprise Search.

**4. "My tasks don't all look alike."** The Claude desktop app has Chat, Cowork, and Code, which suit different kinds of tasks. The app supports three shapes of work: working turn by turn, handing work off, and building software. For each task, Priya asks which shape it calls for. Drafting a tagline in back-and-forth exchanges is turn-by-turn work, while a job she wants to delegate is a handoff. Cowork requires a paid plan, which Team is.